**`handle_item()` called with empty parentheses**

`handle_item()` services one already-claimed work item, and inside a per-session container for self-hosted Claude Managed Agents (beta) the Python call takes no arguments. It reads the session, work and environment IDs from the forwarded `ANTHROPIC_*` variables and the per-session secret from `ANTHROPIC_WORK_SECRET`. The client gets no credential either, since the worker uses the work secret. A real entrypoint also wires SIGINT and SIGTERM to cancellation.

```python
from anthropic import AsyncAnthropic
from anthropic.lib.environments import EnvironmentWorker


async def main() -> None:
    async with AsyncAnthropic() as client:
        await EnvironmentWorker(client, workdir="/workspace").handle_item()
```